`/mnt/session/outputs/` is the directory where an agent in Claude Managed Agents (beta) writes its deliverables while working on an outcome, meaning a goal defined with a rubric and scored by a grader. If the outcome asks for a financial model in .xlsx, the spreadsheet is written to that path. The directory is absent on self-hosted sandboxes, so this location does not apply to sessions that run there.